**As an org admin, what control do I have over Claude web search?**

*I administer our organization in the Claude Console. What can I change, and what will my developers see if I shut it off?*

Web search is enabled for an organization until an administrator disables it. At platform.claude.com/settings/capabilities in the Claude Console, you can turn it off entirely or restrict which domains it searches.

With web search disabled, any Messages API request that includes the web search tool fails as a whole. The API returns a 400 `invalid_request_error` saying that web search is not enabled. Tell your developers to expect that at the request level: the failure does not arrive as an error code inside a search result, so code that only inspects search result blocks won't catch it.